**Q: What should I expect to get out of the sensitivity analysis when Claude writes a trade study with the manufacturing plugin?**

Expect answers to four questions. The trade-study-report skill in the Claude for Manufacturing plugin has Claude vary the criterion weights across the range a reasonable reviewer would consider, and then address each of these:

1. Does the winner change?
2. At what weighting does it flip?
3. Which criterion is the decision actually sensitive to?
4. Is there an option that never wins under any plausible weighting?

The first two concern whether and where the top option is displaced. The third identifies the criterion driving the outcome, and the fourth picks out options that are not really in contention.